Through the Bronto connector, listed in the Claude marketplace, Claude can explore and query data held in Bronto's observability platform. It can discover datasets, inspect their schemas, and search raw telemetry events over any time range. It can also aggregate that data, using counts, sums, averages, percentiles, grouping and time bucketing. Bronto lists these abilities under the heading "What Claude can do."